Listing protocols, getting their metadata, getting their content, and analyzing them are the four actions named in one Claude marketplace plugin's protocol tools. The matching tool names are `protocols_list`, `protocols_get_metadata`, `protocols_get_content`, and `protocols_analyze`. These four are part of the Isometric plugin for Claude, which lists 13 tools in total.